**How many attempts does the Managed Agents reference loop make to deliver an event before giving up? I'm guessing ten.**

Ten is only the SDK layer. In Anthropic's TypeScript reference loop for Claude Managed Agents, the `send` helper wraps `sessions.events.send` on this client:

```typescript
const sessions = client.withOptions({ maxRetries: 10 }).beta.sessions;
```

On top of that, `send` has no attempt limit: for status 408, 409, 429, any 5xx, or an API error with no status, it waits 10 seconds and tries again. It throws when the signal is aborted, when the error isn't an `Anthropic.APIError`, and on 401 or 403. Any other status below 500, such as the refusal for an archived session, is logged and the event is dropped, since a retry can't change that answer.